Before her company publishes its calendar integration for Claude, Ingrid, the engineering director, asks a practical question: what is the team signing up for, and does the obligation end on launch day?

It does not end there. Every server in Claude's Connectors Directory must comply with two documents, the Anthropic Software Directory Terms and the Anthropic Software Directory Policy. Submitting a connector (an MCP server offered through the directory) also commits the author to three things:

- keeping up the connector's security and functionality
- responding promptly to security issues
- providing descriptions and documentation that are accurate

Ingrid can plan around these by reading both documents before the team submits at claude.ai/directory/manage, naming someone to maintain the server and handle security reports, and checking that the listing text matches what the tools really do.